**Inspecting, changing or removing a telemetry destination**

To view the most recent delivery results of a registered OpenTelemetry destination, along with its configuration and state, a client of the beta Claude API uses Retrieve a Telemetry Destination, a `GET`. Altering the settings, the state or the covered workspaces calls for Update a Telemetry Destination, a `POST`. Removing the destination, which also deletes its workspace list, is Delete a Telemetry Destination, a `DELETE`. All three share one path:

```
/v1/organizations/telemetry_destinations/{destination_id}
```